**Q: An API key is an API key, right? I was planning to reuse the Console key from our Claude app for Claude Tag automation.**

That key won't work. The Claude Tag API, which is in beta for Claude Enterprise organizations, doesn't accept keys created in the Claude Console. It takes an Enterprise Admin API key, and that key comes from claude.ai.

Your organization's primary owner creates it on the API settings page, found at **Organization settings > API** (https://claude.ai/admin-settings/api-access). The key also has to belong to your Claude Enterprise organization as a whole. When you request it, ask for the `read:claude_tag` scope, the `write:claude_tag` scope, or both, depending on whether your automation reads, changes, or does both.